While reviving an old market-research tool, a developer finds a bulk survey analysis job configured for Claude Opus 4.1, with Claude Opus 4 in an earlier version. Before reusing the cost estimate, the developer checks what those models cost and where they still exist.

The Message Batches API, which processes Messages requests asynchronously at half the standard price, lists both models at $7.50 / MTok input and $37.50 / MTok output. MTok means million tokens.

Both are retired, with different exceptions. Claude Opus 4.1 is retired except on Claude Models on Google Cloud (Google managed) and Bedrock. Claude Opus 4 is retired except on Claude Models on Google Cloud (Google managed). A listed batch price therefore doesn't signal that a model is active. For comparison, Claude Opus 5.6 costs $2 / MTok input and $10 / MTok output in batches.